"Over 35 to 50 applications" is the count that Coinbase Senior Engineering Manager Varsha Mahadevan gave for what the company had built on its internal AI platform. Coinbase created that platform for rapid experimentation and development, so that teams can prototype new AI use cases and launch them quickly. Anthropic's case study gives its name as CB-GPT (Coinbase GPT).